**Archived Claude projects cannot be deleted**

An archived project in Claude cannot be deleted while it remains archived. The project must be unarchived first, and only then does the option to delete it appear. Unarchiving is done through the three dots ("...") button in the upper right corner, either from the archived projects tab on the Projects page or from inside the archived project.